**Getting an agent's work checked by another agent**

A developer who wants a session's deliverable inspected by something other than the agent that wrote it can have a dedicated checker provisioned. The developer writes down two things in a rubric: the finished state and the way to confirm it. A grader agent, running in a context window of its own, does nothing except check against that rubric. In Claude Managed Agents (beta), the feature that provides this second agent is named Outcomes.